Marisol produces a weekly video call for a cooking school, and she dislikes the grid of equal-sized faces that everyone sees. She asks a developer friend whether a meeting can look designed instead.

Her friend points to immersive mode in the Layers API of the Zoom Apps SDK. Immersive mode creates custom video layouts that replace the standard gallery view, with participant video feeds, backgrounds and web content positioned anywhere on screen.

An example guide to it ships with the Zoom plugin, a partner-built Claude plugin for planning, building and debugging Zoom integrations. The plugin lives in Anthropic's `knowledge-work-plugins` GitHub repository under `partner-built/zoom-plugin`. The guide belongs to its `zoom-apps-sdk` skill, at `skills/zoom-apps-sdk/examples/layers-immersive.md`, and it covers setup, the drawing methods, clearing, exiting and a complete podcast layout.